**Beginner question: can I point Managed Agents webhooks at a hostname whose DNS record goes to a machine on our office's private network?**

No. The endpoint has to be HTTPS on port 443 with a publicly resolvable hostname, and the address matters when Anthropic connects. If the URL resolves to a non-public IP at connect time, the endpoint is disabled immediately and `disabled_reason` is set to:

```
auto-disabled: endpoint URL resolved to an invalid address
```

Because the check happens at connection, a working endpoint is also disabled if its DNS record later changes to a private address. Serve the receiver from a public IP, then reverse the disable in the Console. Anything emitted during the disabled period is not replayed.